`content_block_delta` is the Claude API stream event that carries incremental content, and its `delta.type` says which kind. In a tool-use turn, `text_delta` holds text in `event.delta.text`, while `input_json_delta` holds a fragment of tool input in `event.delta.partial_json`. The fragments arrive immediately when the tool has `eager_input_streaming: true`. This TypeScript SDK code prints both kinds.

```typescript
for await (const event of messageStream) {
  if (event.type !== "content_block_delta") continue;
  switch (event.delta.type) {
    case "text_delta":
      process.stdout.write(event.delta.text);
      break;
    case "input_json_delta":
      process.stdout.write(event.delta.partial_json);
      break;
  }
}
```